**I've covered industrials for years. Am I right that the sector-overview skill in anthropics/financial-services judges concentration by the share held by the five largest players?**

Yes. When the sector-overview skill asks whether an industry is fragmented or consolidated, the measure it names is top 5 market share. Concentration is one of four industry structure items in the market overview step of this skill from Anthropic's market-researcher plugin. The skill also calls for a value chain map that shows where value accrues, and for the sector's business model types, listed as subscription, transaction, licensing and services. Barriers to entry complete the set, with capital, regulatory, technical and network effects barriers named.